Priya leads platform engineering at a logistics company, and she wants to control her organization's coding-assistant settings from her own scripts. She needs to know which part of the Claude platform handles that.

The answer is the Claude Code Managed Settings API, a beta organization API whose endpoints all sit under one path:

```
/v1/organizations/claude_code/managed_settings
```

It covers four things: the organization's managed settings mode, the order of RBAC Groups (the groups that members belong to), the settings attached to each RBAC Group, and the default settings. Three sub-paths divide the work. The `configuration` path handles mode and group order, `rbac_groups` handles per-group settings, and `rbac_group_default` handles the default. Priya can plan her scripts around those three, keeping in mind that the API is in beta.